# Symptom lookup: Claude Platform scripts that behave differently after December 8–10, 2026

Find the symptom in the left column. Each cause is a change released between December 8 and 10, 2026.

| Symptom | Cause | Fix |
|---|---|---|
| An Admin API key freshly created in claude.ai or the Claude Console reaches fewer organizations than an older key does. | From December 8, new keys from those two places covered one organization. Existing keys kept their access. | Check where and when each key was created. |
| A script can view and test telemetry destinations but can't add, change, disable, or delete one. | From December 9, API keys from the Claude Console, Admin API keys included, were limited to viewing and testing. | Use the Console, an admin sign-in to the `ant` CLI, or a service account's `org:admin` token. With a sign-in or token, leave `ANTHROPIC_API_KEY` unset. |
| An export of the Compliance API Activity Feed ends early. | A page can hold fewer than `limit` activities, as noted on December 8. | Keep paging until `has_more` is `false`. |
| Claude Managed Agents responses show `always_allow` on a custom tool that never had a policy. | Permission policies arrived December 9, and that value appeared on custom tools without one. | Update `ant` before your next `ant apply`. |
| Span volume jumps while a Message Batch is processed. | As reported December 10, the API emits `anthropic.messages.create` spans for a batch's requests. | Send the batch's create request with a `traceparent` header with the sampled flag off. |

For the last row, also check whether the destination is set to Full content. If it is, the batch spans include the requests' prompts and replies.